`srt-proxy`, the standalone HTTP proxy from Anthropic's Sandbox Runtime, depends on the decider, a separate process that allows or denies every request. If the decider dies, pending requests are answered 503 and the proxy exits. The embedding host, which runs both processes, learns of this from the proxy's exit and from its own end of two streams: the decider stream and the lifeline, a pipe the host holds whose read end is passed with `--lifeline-fd`.